No disconnect feature has been coded yet in a hiking-trail review app, and a member wants the link to her Claude account removed today.

The developer can do it by hand in the Claude Console. For signing in with Claude (beta), the link is a sign-in connection, and someone with the Admin role opens the app from the OAuth apps page and then:

1. Finds the member's `sub`, from her ID token claims, on the **User events** tab and copies her most recent **Connection ID**.
2. Switches to the **Overview** tab and locates the row with that ID.
3. Opens the row's menu, selects **Unlink** and confirms.

Matching the ID matters, because these rows don't name the user and an unlink can't be undone. If the ID can't be found, the developer asks the member to unlink on claude.ai.